**How partial matches count toward Pass@k**

Suppose a test query has two golden (correct) chunks and only one of them shows up in the first k retrieved results. That query earns 0.5, because its score is the fraction of golden chunks found. Summing these fractions, dividing by the total query count and scaling by 100 yields a percentage, the Pass@k rate. In the Python code of the Claude Cookbook's September 13, 2024 contextual retrieval guide, this calculation lives in `evaluate_retrieval`, which hands back the percentage, the unscaled average and the query count:

```python
return {"pass_at_n": pass_at_n, "average_score": average_score, "total_queries": total_queries}
```